An agent sends `thinking: {"type": "enabled", "budget_tokens": 10000}` to the Claude API and never sees thinking after a tool result. If the model is Claude Opus 4.6, the thinking mode explains it. Manual extended thinking is accepted on Claude Opus 4.6, yet it does not interleave thinking with tool calls there. The fix is to replace the manual setting with `thinking: {"type": "adaptive"}` and steer depth through `effort` in `output_config` instead of a token budget. Adaptive thinking is the sole source of interleaved thinking on Claude Opus 4.6.